**Do I need to run a server on my own machine to use the Grafana Cloud plugin with Claude? I assumed MCP servers always had to be installed locally.**

Not for this one. The Grafana Cloud plugin in the Claude plugin marketplace is a hosted MCP server, and its listing says that no local installation is required. Because the server is hosted, you connect to it instead of installing it on your computer. Its stated purpose is AI-assisted observability for Grafana Cloud. The listing sums this up in one line: "Hosted MCP server for AI-assisted Grafana Cloud observability — no local installation required." The marketplace page for the plugin has an "Add to Claude" link.